Narrowing a self-hosted Claude Managed Agents worker (beta) to bash plus a single custom tool takes one line in the Python SDK, where `get_order_status` is the custom tool:

```python
tools=lambda env: [beta_bash_tool(env), get_order_status]
```

Here `env` is the session's `AgentToolContext`, and the returned list is everything the worker will answer. The standard agent toolset is only the default, so any tool the agent can call must appear in a list you supply. The function is passed to `EnvironmentWorker` as the `tools` option, which the Go SDK calls `ToolsFunc`.